**I read that the Claude API can retry a declined request on another model within the same call. Our ticket tagger runs on Claude Haiku 5.5, so that should work for us, right?**

What you're describing is server-side fallback (beta), and Claude Haiku 5.5 is the exception: it doesn't work for that model. When a safety classifier declines a Haiku 5.5 request and the response has `stop_reason` set to `refusal`, you have two ways to get an answer from another model. Client-side fallback (beta) is one setting on the SDK client, and each retry is another request. Your own retry code suits custom logic, but you write it yourself. Either way, send the retry to a different model, since the same model usually declines the same request again.